**Is "AI Fluency for small businesses" only for the owner? My employees need help with AI more than I do.**

It is meant for your employees too. "AI Fluency for small businesses", a Claude Academy resource, is aimed at both small business owners and their staff. Its purpose is to build practical AI collaboration skills, and it does that through the 4D Framework, whose four parts are Delegation, Description, Discernment, and Diligence. You can find it among the "Start here" resources in the Claude Academy collection "Claude for small business".